# A tunnel in a forgotten terminal tab

The developer behind a climbing gym's route-setting assistant reaches her self-hosted Claude Managed Agents server on Kubernetes through a local tunnel opened that morning with `kubectl port-forward`. She is upgrading to 0.20.0 and is about to send a test request through the same tab.

That command needs a restart first. It is the final item in starting the new release on Kubernetes:

1. Check `pg_stat_activity` for long-running queries or transactions.
2. Upgrade the server chart with `helm upgrade`.
3. After that succeeds, upgrade the sandbox chart for each environment.
4. Restart `kubectl port-forward`.

The fourth step applies only to operators who reach their server this way. With the tunnel running again, she can check the upgrade by starting a session and asking the agent to run a command.